Volunteers at a charity book sale want to ask Claude for the combined takings of two tables. The TypeScript app behind it has few dependencies, and its maintainer would rather not add a validation library.

`betaTool()` in Anthropic's TypeScript SDK suits that preference. It defines a tool for the beta tool runner from a name, a description, a JSON Schema, and a `run` function that executes when Claude calls the tool.

```typescript
import { betaTool } from "@anthropic-ai/sdk/helpers/beta/json-schema";

const calculateSumTool = betaTool({
  name: "calculate_sum",
  description: "Add two numbers together",
  inputSchema: {
    type: "object",
    properties: {
      a: { type: "number" },
      b: { type: "number" }
    },
    required: ["a", "b"]
  },
  run: async (input) => String(input.a + input.b)
});
```

One caution applies: the `input` Claude generates for this tool is not validated at runtime. If the maintainer needs certainty that `a` and `b` are numbers, that check goes inside `run`.